**The second tunnel client failed while I was moving our Claude Enterprise MCP tunnel to a new connect token on Docker Compose. I've removed it, but the fix has to wait until Monday. Can I just leave things as they are?**

Put the old token back first. The old tunnel client is still serving, but it reads `data/connect-token` if it restarts, and that file now holds the new token. Take the old token from your secrets manager, where it stays until it's revoked. Then, in the same shell and deployment directory, rerun the **Store the new token** command and enter the old token:

```bash
(
  sudo -v && printf 'Connect token: ' && read -rs TOKEN; echo
  [ -n "$TOKEN" ] && printf %s "$TOKEN" |
    sudo install -m 0400 -o 65532 -g 65532 /dev/stdin data/connect-token &&
    sudo ls -l data/connect-token
)
```

The listing should show the current time and a size above zero.